Better metadata generation, multilingual support and overall user experience for clients are the three improvements that one European software company sought by building on Claude in Amazon Bedrock. The company sells digital asset management (DAM) solutions, meaning systems for organizing, searching and using visual content such as images. It is Wedia Group, which Anthropic's customer case study lists as a small business in the software industry, located in Europe.